A reviewer at an advisory firm is reading a draft web page that quotes a glowing comment about the firm. She wants the page's wording checked, and she also needs to know who the quoted person is to the firm.

Claude for Financial Advisors, a plugin for Claude Cowork, has two helpers that split these questions. `compliance-scan` scans one piece of client-facing content against the Marketing Rule's seven general prohibitions and the specific content rules, such as those on performance, testimonials, third-party ratings and promissory language. `compliance-lookup` checks one thing against one connected system on behalf of the plugin's `compliance` skill, which writes or reviews material to SEC rules for investment advisers. One such check is a testimonial author's tie to the firm: client status, relationships and conflicts. The plugin is not legal advice.